Priya, a freelance developer, has been asked to add live video calls to a tutoring website, and she wants one mental model before she reads method after method. The video-sdk skill of the partner-built Zoom plugin, in Anthropic's knowledge-work-plugins repository, gives her one. It says that every feature of the Zoom Video SDK for Web follows the same universal five-step pattern, so learning the pattern once lets her implement any feature.

```
1. Create Client    →  client = ZoomVideo.createClient()
2. Initialize SDK   →  await client.init(language, dependentAssets, options)
3. Join Session     →  await client.join(topic, signature, userName, password)
4. Get Stream       →  stream = client.getMediaStream()  ← ONLY AFTER JOIN!
5. Use Features     →  await stream.startVideo() + client.on('event', handler)
```

The fourth step carries a timing condition: the media stream is fetched only after the join. The fifth step pairs actions on the stream with event handlers registered on the client.